Luis is adding a dropdown to an internal research tool so that teammates can choose between a quick pass and a very thorough one. The tool calls Claude Opus 5, and he needs the exact list of values to send and which one to preselect.

The setting he wants is the `effort` parameter, which controls how much Claude Opus 5 thinks before it responds. It has five levels:

- `low`
- `medium`
- `high`, which is the default
- `xhigh`, meaning extra high
- `max`

Preselecting `high` makes the dropdown match the default. The chosen value goes inside `output_config`, not next to the `thinking` block, so a request for the top level in the Python SDK includes `output_config={"effort": "max"}`. Luis needs no field for a token budget, because thinking on Claude Opus 5 is adaptive.